# Comparison: workflow changes for three ways to sign in to the Claude Security GitHub Action

The Claude Security Plugin's GitHub Action, `anthropics/claude-plugins-official/plugins/claude-security`, accepts a Claude API key in `anthropic_api_key`. Other methods replace that key by changing a few lines, while the action's remaining inputs stay. The three methods compared here all add `id-token: write` to `permissions`.

| | Workload identity federation | Amazon Bedrock | Google Cloud's Agent Platform |
| --- | --- | --- | --- |
| Sign-in step | None in the sample | `aws-actions/configure-aws-credentials@v4` | `google-github-actions/auth@v2` |
| Action inputs | `anthropic_organization_id`, `anthropic_federation_rule_id`, `anthropic_service_account_id`, `anthropic_workspace_id` | `use_bedrock: "true"`, among others | `use_vertex: "true"`, `vertex_project_id`, `vertex_region: global`, `default_sonnet_model: claude-sonnet-5`, `default_opus_model: claude-opus-4-8` |

Federation fills its four inputs from the repository variables `ANTHROPIC_ORGANIZATION_ID`, `ANTHROPIC_FEDERATION_RULE_ID`, `ANTHROPIC_SERVICE_ACCOUNT_ID` and `ANTHROPIC_WORKSPACE_ID`. A leftover `anthropic_api_key` takes precedence over federation, so it must not be passed alongside them.

Google Cloud's sign-in step reads `GCP_WORKLOAD_IDENTITY_PROVIDER`, the provider's full resource name, and `GCP_SERVICE_ACCOUNT`, the account's email address. The step carries a condition that skips it for external branches, meaning pull request branches in another repository.

Bedrock, like Foundry, matches full OIDC subjects, built on the repository's subject value: `<subject>:pull_request` for pull request reviews, and `<subject>:ref:refs/heads/<branch>` for each branch that a scheduled or manual scan uses.

One check applies after a scan by any method. This command prints the single host that model requests can reach, which shows the provider in use:

```bash
gh run view RUN_ID --log | grep -oE 'ALLOWED: [a-z0-9.-]+:[0-9]+'
```